**Anthropic Python SDK 0.6.0: binary data, uploads and BaseModels**

Version 0.6.0 of the Anthropic Python SDK (anthropic-sdk-python), released 2023-11-08, changed how the client handled data in both directions. For responses, it allowed binary returns and supported passing a chunk size for binary responses. For requests, it improved the file upload types and supported passing BaseModels, which are model class instances, to request params at runtime.